**Our app calls Claude through Amazon Bedrock. For the eval's judge I'll just use the first-party Anthropic API client, since the judge isn't part of the app. Fine?**

Use Bedrock for the judge too. A Claude app can call any of several providers: the first-party Anthropic API, Claude Platform on AWS, Amazon Bedrock, Vertex AI or Foundry. All code in the eval runner must use the same provider's client class and model-ID format as the app under test, and that rule explicitly includes judge calls, meaning the model calls that grade outputs. Check which provider the app's entry point calls before writing any runner code. In your case, that means the Bedrock client class and Bedrock-format model IDs throughout.